A check, in the risk detection feature of self-hosted Claude Managed Agents, reviews agent sessions for risky acts within fixed bounds. It covers only the agents that were selected, which an administrator does, and only their sessions from the last 28 days. Very large sessions are skipped. Spend is limited to $2,000 USD a day at list prices.